**What does Claude do in Zoom Docs?**

In Zoom Docs, Claude helps turn meeting content into actionable collaborative documents, wikis and plans. Anthropic's case study on Zoom lists this among the features of Zoom AI Companion, the AI assistant that Zoom powers with Claude and other third-party models. The aim is to streamline post-meeting follow-ups and documentation, which the case study describes as often time-consuming. It ties the feature to a problem raised in a Morning Consult survey commissioned by Zoom, in which leaders and employees reported insufficient time between meetings or chats to complete tasks.